**Project layout in the mcp-builder SDK v2 guide**

The SDK v2 guide in Anthropic's mcp-builder skill gives a directory layout for a TypeScript Model Context Protocol (MCP) server. Source files live in `src/`, a self-check client lives in `scripts/`, and build output goes to `dist/`, whose entry point is `dist/index.js`. The role of each part is shown below.

```
{service}-mcp-server/
├── package.json
├── tsconfig.json
├── README.md
├── src/
│   ├── index.ts          # createServer() factory and transport selection
│   ├── api.ts            # Upstream API client and error messages
│   ├── tools/            # One registerXxxTools(server) function per domain
│   └── constants.ts      # API_BASE_URL, CHARACTER_LIMIT
├── scripts/
│   └── smoke.ts          # Self-check client
└── dist/                 # Build output (entry point: dist/index.js)
```